**Our firewall rules refer to lots of named addresses and services. Can the Palo Alto plugin for Claude look those up, including the groups?**

It lists tools for both the individual objects and their groups. PanOS MCP, the Claude marketplace plugin for Palo Alto Networks PA-Series firewalls and Panorama, names four such tools on its listing. For addresses there are `get_address_objects` and `get_address_groups`, and for services there are `get_service_objects` and `get_service_groups`. Objects are one of the areas the listing names among its 16 modules, along with security policies, NAT, VPN, logs, WildFire, GlobalProtect and decryption.